**Basic create, read, update and delete for sessions in Zoom Events: which routes?**

Two paths cover it in the Zoom Events API. The collection path handles listing and creation, and the path with a session ID handles one session:

```
GET    /zoom_events/events/{eventId}/sessions              getEventSessionList
POST   /zoom_events/events/{eventId}/sessions              createEventSession
GET    /zoom_events/events/{eventId}/sessions/{sessionId}  getEventSessionInfo
PATCH  /zoom_events/events/{eventId}/sessions/{sessionId}  updateEventSession
DELETE /zoom_events/events/{eventId}/sessions/{sessionId}  deleteEventSession
```

The right-hand column is the operation ID. Updates to a session use PATCH. These five belong to the Sessions tag, which is the largest tag in the API at 15 operations; the other ten cover interpreters, the join token, livestream configuration, polls and reservations.